FINRA Rule 2210, as summarized in the July 2026 compliance checklist of Anthropic's Claude for Financial Advisors plugin, requires retail communications to be fair and balanced, with no exaggerated, unwarranted or misleading claims. It also sets principal approval and filing requirements for certain categories. The checklist places the rule among those for broker-dealer activity, including dual registrants, meaning firms that are both a registered investment adviser and a broker-dealer.